Kate Hostetler, Senior Product Marketing Manager at Miro, told Anthropic that she had expected Claude Cowork to be "an output machine" that would churn out drafts, dashboards and briefs faster. She said it does all of that. What surprised her was how much of its real use is thinking instead of producing. Hostetler started talking through half-formed problems with Cowork, having it pressure-test her logic, flag what she is missing and push back instead of just agreeing.